**IRB reporting in Anthropic's clinical trial protocol skill**

Anthropic's clinical trial protocol skill names three kinds of events reportable to the institutional review board (IRB): serious adverse events (SAEs) that are both unexpected and related, deaths, and protocol deviations involving increased risk. Timing follows the IRB's own requirements, typically within 5-10 calendar days for unexpected related SAEs. Reports go through the IRB submission portal or by email, and the annual continuing review includes a summary of all SAEs.